Every night a restaurant chain overwrites its menu file at the same web address. The ordering assistant, built on Claude Haiku 5.5, includes that address in the first message, and catering conversations that span several days sometimes begin failing with a 400 error although nobody touched the message text.

The cause is the prefix check on models with preserved thinking, which include Claude Haiku 5.5. Thinking becomes invalid when something earlier in the conversation changes, and for a file sent by URL the Claude API compares the bytes it fetched. A new menu behind an old address is different bytes.

When the content behind a URL can change, send the file as a `file_id` or as base64, and do so from the first request of the conversation. A URL remains suitable for content that stays fixed, even if an expired signed link must be replaced with a fresh one.